**Which skill in the Ultralytics YOLO plugin is the catch-all?**

That is the skill named yolo. The Claude marketplace listing for the Ultralytics YOLO plugin says to use it for "ANY task involving Ultralytics Platform, the ultralytics Python package, yolo CLI, YOLO model weights (.pt), dataset annotation, training, validation, prediction, tracking, export, deployment". Its scope therefore includes the tools (Platform, the `ultralytics` package and the `yolo` command-line interface), the `.pt` weight files, and the steps from annotating data through to deploying a model. The plugin's other seven skills, such as yolo-training and yolo-export, have narrower descriptions.